# Decision guide: installing, disabling and loading Claude Code plugins

Three Claude Code releases in May 2026 shaped the choices around plugins. Each question below points to the screen, command or flag that answers it.

**Is the plugin worth its context?** Look at the marketplace browse pane of `/plugin`. Version 2.1.143 (May 15, 2026) added projected context cost there, as token estimates per turn and per invocation.

**How recent is it?** From 2.1.144 (May 19, 2026), the browse and discover panes showed when a plugin was last updated.

**What will it bring with it?** In 2.1.145 (May 19, 2026), the Discover and Browse screens began listing a plugin's commands, agents, skills, hooks and MCP/LSP servers ahead of installation.

**Can I switch one off?** That depends on the other plugins. Version 2.1.143 introduced dependency enforcement: `claude plugin disable` refused whenever another enabled plugin depended on the target, and it offered a disable-chain hint that could be copied and pasted.

**Do I have to enable dependencies by hand?** No. Under the same release, `claude plugin enable` force-enabled transitive dependencies, meaning the dependencies of dependencies too. Enabling one plugin could therefore turn on several.

**Should background sessions use a plugin directory?** Give it to the agent dashboard. In 2.1.143, `claude agents` took `--plugin-dir`, together with `--add-dir`, `--settings` and `--mcp-config`, and applied these to the dashboard and to the background sessions it dispatched. A second group of flags, `--permission-mode`, `--model`, `--effort` and `--dangerously-skip-permissions`, set defaults for those dispatched sessions.